**I've got my differentially accessible peaks out of PeakVI. How do I hand them to a motif tool?**

The PeakVI reference in the scvi-tools skill of Anthropic's bio-research plugin exports the significant peaks to a BED file and then runs HOMER, MEME or chromVAR on them. In the code below, `da_sig` is the filtered table of significant differential accessibility results, indexed by peak name, and `peak_bed` is a DataFrame with `chrom`, `start`, `end` and `peak` columns parsed from names like `chr1:1000-2000`. The output is tab-separated, with no header row and no index column:

```python
sig_peaks = da_sig.index.tolist()
peak_bed_sig = peak_bed[peak_bed['peak'].isin(sig_peaks)]
peak_bed_sig.to_csv("significant_peaks.bed", sep='\t', index=False, header=False)
```